**Incident review (illustrative): a test suite throttled during environment setup**

*Product:* Claude Managed Agents (beta)

**What happened.** A continuous-integration suite started twelve workers at once. Each worker created an environment, retrieved it and deleted it at the end, all through a hand-written HTTP client. Many calls failed with HTTP `429`, and the error body carried the type `rate_limit_error`.

**The first guess.** The team checked its token usage and found plenty of room under ITPM and OTPM, the organization's input and output tokens-per-minute limits. That reading was correct but beside the point. Managed Agents endpoints have request-per-minute (RPM) limits that apply per organization and are separate from the Messages API token limits. ITPM and OTPM still matter for Managed Agents, because model inference inside a session draws from them, but these failures came before any session ran.

**The cause.** All operations on Environments share one allowance: 60 requests per minute per organization, with at most 5 concurrent. Creates, reads and deletes all count toward it. Twelve simultaneous calls exceeded the concurrency cap, and the client's instant retries added to the per-minute count.

**What made it worse.** A rate-limit response includes a `retry-after` header that states how many seconds to wait before retrying. The custom client never read it.

**Changes made.**

1. Environment calls now pass through a shared gate that allows no more than 5 in flight and no more than 60 per minute across all workers.
2. The suite calls `client.beta.environments.*` through the Anthropic Python SDK, which reads `retry-after` and retries automatically.
3. The dashboard charts request counts and token usage separately.